"Don't let infrastructure slow down your agent build," an Anthropic article, names expert judgment as the main dependency for agent evals. It observes that experts can rarely put years of career judgment into words on request. What they can do is look at a specific case, read what the agent concluded and say what is wrong. In the article's hypothetical example, an accounts payable team reviewing an invoice exception says "that's wrong, a small overage from this supplier is always the freight surcharge."